`seo-tools` is the skill in the Windsor.ai for Web Analytics plugin for Claude that reads SEO (search engine optimization) tool and webmaster data through Windsor.ai. From Semrush, Ahrefs, SE Ranking and Serpstat it reads rankings, keywords, backlinks and competitors. It also reads search performance from Bing Webmaster Tools and data from PageSpeed Insights.